Two rules in Tomás's Model Context Protocol (MCP) proposal resist testing. One says to retry on a 503, which needs fault injection that the test framework lacks. The other concerns the font in which a client displays text.

SEP-2484 (created 2026-03-27, status Final) treats these as two kinds of exclusion in the traceability file, the YAML file that maps requirements to conformance checks. A framework gap is behavior that is observable but that the framework cannot express yet; it should link a tracking `issue`. A requirement that is not protocol-observable, such as client rendering or implementation internals, needs only the `excluded` reason.

```yaml
  - text: "MUST retry on 503"
    excluded: "Requires fault injection; not currently supported by framework"
    issue: https://github.com/modelcontextprotocol/conformance/issues/N
  - text: "MUST be rendered in a monospace font"
    excluded: "Client rendering; not observable at the protocol level"
```